A QA engineer on a recipe-sharing site habitually tags her address for each project. She asks to be added as a tester under `name+test@example.com`, though her Claude account uses `name@example.com`. When she tries the login, she is told that the app is still in testing.

The mismatch is the cause. In Sign in with Claude, which is in beta, an unpublished OAuth app admits only the people on its **Test users** list, and each address must match the Claude account's address exactly. `name+test@example.com` is a different address from `name@example.com`.

Letter case is the one exception: `Name@Example.com` matches `name@example.com`. To fix the entry, the developer opens the app's **Settings** tab in the Claude Console, enters the account's real address under **Test users**, clicks **Add**, and clicks **Save changes**.